Sending this block right away, while a build carries on in the background, requires control over each `tool_result` that goes into `messages`:

```json
{ "type": "tool_result", "tool_use_id": "toolu_01", "content": "The build has started.", "status": "running" }
```

On the Claude Messages API, that control comes from a tool loop that you write yourself around direct API calls. A tool function registered with the Anthropic SDK's tool runner can't produce the block. The runner also can't handle the `wait` tool, which Claude calls when it needs a result to continue: it replies with its unknown-tool error, for example `Error: Tool 'wait' not found`. Async tools and the tool runner therefore don't combine.